# Timeline of a StockPilot submission

The submit-solution skill in the GitHub repository anthropics/cwc-workshops moves an attendee of the StockPilot agent-decomposition workshop from finished code to an open pull request (PR) in five steps, each carried out with Claude's help.

**Step 1: Ask.** Claude asks the attendee about their experience of the workshop and saves the answers.

**Step 2: Show.** The attendee sees what is being submitted.

**Step 3: Commit and push.** The solution goes onto its own branch.

**Step 4: Open the PR.** Claude creates it with the feedback in the body:

```bash
gh pr create --title "Workshop solution — <name>" --body-file -
```

The body is filled in from steps 1 and 2, using this template:

```markdown
## My decomposition

- Subagent approach: <callable_agents | spawn_subagent | inline | other>
- Final eval score: <NN>%
- Tools I dropped: <list>
- Skills I enabled: <list>

## Workshop feedback

**Hardest part:** <their answer>

**One thing I'd change:** <their answer>

**Anything else:** <free text — leave blank if nothing>
```

The first half describes the technical choices and the result, and the second half carries the attendee's opinion of the workshop. "Anything else" is free text that may be left blank.

**Step 5: Confirm.** Claude gives the attendee the PR URL and thanks them. The skill also asks Claude to pass on that every PR is read by the facilitators and that the feedback directly shapes the workshop's next run.